A student building a study-group app for Android has the attendee side planned out. Next she wants the group organizer to open the Zoom session from inside the app, and she asks whether hosting takes anything that joining does not.

It takes one more value, `ZOOM_ZAK`. The Zoom plugin in Anthropic's knowledge-work-plugins repository describes it, in its Android Meeting SDK reference, as the host authorization token. Its requirement reads "Host start", so it is needed when a meeting is started as host.

The token comes from a different place than the other settings. The SDK key and secret are under App Credentials in Zoom Marketplace, while `ZOOM_ZAK` is obtained through the Zoom REST API token flow. For the organizer, she also needs `ZOOM_MEETING_NUMBER`, which is required to join or start, and `ZOOM_ROLE` set to `1`, the host value.